On Monday morning, a recruiter at a staffing agency wants to know which offer letters are stuck with him and which are stuck with the candidates. He would also like to find out without leaving the conversation he has open in Claude.

The Claude marketplace listing for the Signeasy plugin describes this view. It says the plugin shows which contracts need the user's action, which are waiting on others and which have been completed. It also says the plugin gives quick visibility into who has signed and who is still pending. The stated purpose is to let users "stay on top of contract workflows without switching tools." For the recruiter, those three groups separate the letters he must act on from those held by other people and those already finished, and he can ask about them in natural language.